The test event landed in the log tool, and a developer at a museum audio-guide company is ready to call the work finished. Half the test remains.

The job reads Security posture activities from the Compliance API Activity Feed into a security information and event management (SIEM) system. Each run re-reads a 4-hour look-back window, so consecutive runs overlap and return activities already seen. Deduplicating on `id` is therefore required:

```text
for activity in page.data:
  if activity.id is not in stored_ids:
    store(activity)
    add activity.id to stored_ids
```

To prove that this check works, the developer runs the loop once more after the new `org_security_control_attestation_updated` activity has been stored. A correct loop does not store that activity a second time. If a second copy appears in the SIEM, the `id` check is broken.